**Which edits to a Bundle credential produce which events**

Changing the hosts of a Claude Tag Bundle credential leaves two Activity Feed events, a credential event and a rule event. A new name or new `auth` falls under the credential event, which identifies the credential through `credential_id`. New paths fall under the rule event, which identifies it through `injected_credential_id`. The credential event is named `ccr_agent_proxy_credential_updated`, and the rule event is named `ccr_agent_proxy_rule_updated`.